**We're on Claude Enterprise. I can't make one of the artifact types our plan includes, and I can't share my deck with an outside contractor. Is something broken?**

It may be a setting rather than a fault. On Claude Team and Enterprise plans, an owner of the organization controls two things about artifacts, the decks, docs, and other work Claude builds beside your conversation. The owner decides which kinds of artifacts members can use, and the owner decides whether members can share artifacts outside the organization. Ask an owner of your organization about both. If outside sharing is allowed, keep in mind that people you invite to an artifact need a Claude account.